A coffee roaster with three shopfronts uses one point-of-sale system across them. She wants payment figures that cover every shop, and she is puzzled that no payouts appear for her live account.

For Square, the connector map of Anthropic's Small Business plugin addresses both points. The Square connector holds orders with line items, a catalog with images, inventory counts, payments and payouts, and the merchant record carries country and currency. Payments list one location per call, so skills iterate over locations, calling once for each of the roaster's shops. On payouts, the map warns that they "can be structurally absent on a production account," so an account like hers may show none even though the connector lists payouts among what it holds. In the plugin's categories, Square counts as both a storefront and a payments connector.